A developer looking for minimal examples of the Orchestrator-Subagents or Evaluator-Optimizer agent workflows can find both named in the README at `patterns/agents` in the GitHub repository `anthropics/claude-cookbooks`. That README introduces the Building Effective Agents Cookbook, and it places these two workflows, and only these two, under the heading Advanced Workflows.